A graduate student setting up a Cloudflare Worker example wants just one agent and one environment. Her terminal is sitting one folder too high, and she is about to run the setup command from there to save a `cd`.

The webhook-demo README in the `anthropics/claude-quickstarts` repository warns against this. The `ant` CLI command `ant apply` walks the directory it is given. Run from the parent directory, `self-hosted-sandboxes/`, it would also create the agents and environments that four other demos declare: `docker/`, `docker-memory/`, `archil/` and `openshell/`. To get only the shared webhook agent and its self-hosted environment, she should change into `managed-agents/self-hosted-sandboxes/webhook-demo/` and run the command there:

```sh
ant apply .
```

The command shows its plan and creates the two resources once she approves.